**Surface (Claude Enterprise)**

A surface, in Claude Enterprise, is a place where an organization's members use Claude. One contract can include several of them. Claude chat, Claude Cowork, Claude Code and Claude for Microsoft 365 are examples. Under most Claude Enterprise contracts, each surface that the contract covers is available for the organization to switch on. Availability under the contract is only the starting point, since who can then use a switched-on surface depends on each member's role.